# How to write the closer segment with the QuickDesign skill

In the open → reveal → close structure that the QuickDesign skill (anthropics/claude-plugins-community) prescribes for three-segment commercials, the closer is segment 3. It follows an open that hooks attention and a reveal in which the visual changes meaningfully. Its job is to resolve the story: recall the open, land the call to action and end on the brand mark.

1. **Reject a "still life" reference image.** This is the skill's cardinal rule for closers. A subject who is already lying down, fully relaxed, with hands at the sides or mouth closed is in the final pose. According to the skill, the video model Seedance (listed as Seedance 2.0 in the QuickDesign CLI) then has nowhere to go and renders 11 seconds of frozen footage that looks dead.
2. **Use an action-loaded reference.** The subject should be caught mid-gesture: pointing at something, mid-stride, turning the head or reaching toward an object. Generate it with nano-banana-2 if needed.
3. **Check for a state conflict.** If the closer needs a significantly different state that the source reference contradicts, such as hands holding a product up, make a state-matched reference with nano-banana-2 (about 24 credits per edit at 2K). Otherwise the reference beats the action description and the break shows at the cut.
4. **Write motion verbs.** The skill's model line is "She lowers her hand from the wall, takes a small step back, and gives a soft shrug-smile". It labels "she quietly looks at the wall, camera holds steady" a frozen recipe.
5. **For voiceover spots, work with gaze, posture and props.** When the on-screen model is not speaking, those carry the arc, not mouth movement.

Every closer should include a small movement payoff.